The `cold-start-interview` skill of the `regulatory-legal` plugin (anthropics/claude-for-legal) looks for a shared company profile at `~/.claude/plugins/config/claude-for-legal/company-profile.md`. If the file exists, Claude is told to read it and show a one-line confirmation, to which the user can say "update" to change the profile; once the user confirms, the company questions are skipped. If it is missing, Claude is to ask those questions and write the profile following the template `references/company-profile-template.md` in the plugin root, so that the other legal plugins can read it and skip them.